**Two clouds, two leftover suspects**

An airline-crew scheduling vendor runs on both AWS and Microsoft Azure. Linking fails on each with "Couldn't verify access" in Anthropic's Verification Portal. The engineer has waited, retried, and eliminated every cause that the portal lists below the message.

Each cloud has one more thing to check.

On **AWS**, ask the AWS admins whether a resource control policy stops principals outside the AWS organization from assuming roles.

On **Microsoft Azure**, find out whether someone gave Anthropic's app the Reader role in another way, for example in the Azure portal. If so, delete that role assignment. Then have a subscription owner run the second of the Verification Portal's two commands again.

These checks come last, after a minute's wait, a click on **Try again**, and the portal's own list of likely causes.